**Our repo enables the security-guidance plugin in `.claude/settings.json`. I'm scared to uninstall it because that'll edit the shared file and turn it off for my whole team, won't it?**

Not unless you pick that option. When a project's `.claude/settings.json` enabled the plugin, uninstalling it from `/plugin` in Claude Code leaves the checked-in file alone and writes an override to your `.claude/settings.local.json`. The plugin stays off for you, and your teammates keep their security reviews.

The same dialog does offer a team-wide choice: uninstalling for everyone, which removes the plugin from the shared `.claude/settings.json`.

Managed settings are a different case. If the plugin was enabled that way, `/plugin` refuses **Disable plugin** and **Uninstall**.